The nf-core/atacseq samplesheet, as described for version 2.1.2 in the bio-research plugin's reference (anthropics/knowledge-work-plugins), is a CSV file with four columns, all required. `sample` holds the condition or group identifier, `fastq_1` the absolute path to R1, `fastq_2` the absolute path to R2, and `replicate` an integer replicate number. Paired-end data is required. Replicates of one condition repeat the `sample` name and take different `replicate` numbers:

```csv
sample,fastq_1,fastq_2,replicate
CONTROL,/path/to/ctrl_rep1_R1.fq.gz,/path/to/ctrl_rep1_R2.fq.gz,1
CONTROL,/path/to/ctrl_rep2_R1.fq.gz,/path/to/ctrl_rep2_R2.fq.gz,2
```